Some code that an attacker can reach early is used, intended by the developer and impossible to gate, yet it still belongs on a map of exposure. That map, the reachability inventory, is independent of configuration and covers code reachable before authentication, without any victim action (0-click), or ahead of a required protocol state transition. In the attack-surface-analysis pipeline of Anthropic's Claude Security plugin, stage 2 produces it. Stage 1 leaves the inventory alone and works on gating what a default configuration can reach.